**Decision guide: replace, upgrade, or call the account team for a research preview MCP tunnel**

Claude Enterprise organizations with an MCP tunnel from the research preview choose a path by what the tunnel's page shows in **Organization settings > Tunnels**. The tunnel goes on working in the meantime. Whatever the path, first review access, any Tunnels API key used to install, the IP allowlist, and any Beta token.

**Does the page lack both a Beta badge and a Beta token?** Then the organization doesn't have access to MCP tunnels yet. Taking part in the research preview doesn't grant it, so request it from the Anthropic account team and look at the page again afterward.

**Does the banner read "This is a beta tunnel"?** No in-place upgrade exists. Build a new tunnel and keep the old one running until the replacement is done. Never change the old install's chart: under Argo CD or `helm template`, nothing prevents chart 3 from replacing it.

**Does the page show "Use connect tokens for this tunnel" or a Beta token, with a `3.0.0-alpha` chart installed?** Alpha releases use different values and image names, so get the steps from the account team before creating a token or upgrading. The tunnel's ID, domain, and connectors survive this upgrade, although long calls can be cut.

**Does it show the same text or token, but on release 3.0.0 or later?** Follow the regular upgrade to a new release. Don't rotate the Beta token for it, since every tunnel client using that token would be disconnected.

For the last three cases, the banner or token decides the path, and the badge doesn't.